Mei pays for her own claude.ai subscription and uses it for side projects. Her employer has just handed her a credential for the company's proxy and asked her to run Claude Code through it for work. She worries that a heavy week of work will eat into her personal plan.

It won't. The proxy is a gateway, which sits between Claude Code and the model provider. When a developer connects through it with a gateway credential, the usage is billed to the organization's provider account at API rates. Mei's claude.ai subscription is neither used nor charged.

The gateway credential is the condition that matters. Had she set only `ANTHROPIC_BASE_URL`, without a gateway credential or a company sign-in, her saved claude.ai login would remain active, and her subscription's usage limits and billing would apply.